An aquarium's feeding-log assistant worked well on the developer's laptop. On the staff network, where connections drop, it stops responding, and it also never answers when the agent asks permission for a tool from a connected MCP server.

The app uses a minimal Claude Managed Agents (beta) stream loop in Python, where `handle_custom_call` is its own function:

```python
with client.beta.sessions.events.stream(session.id) as stream:
    for event in stream:
        match event.type:
            case "agent.custom_tool_use":
                handle_custom_call(event)
            case "session.status_idle" if event.stop_reason.type != "requires_action":
                break
```

Such a loop doesn't handle dropped streams or restarts. It also leaves confirmations for built-in and MCP tools unanswered, because those calls arrive as `agent.tool_use` and `agent.mcp_tool_use` events.

For production in Python, TypeScript, or Go, consider the SDK's tool runners, which reconnect for you. The alternative is to reconnect in your own code, keeping in mind that a stream delivers only the events emitted after it opens.